**Q: A coworker told me the Nimbus Land plugin for Claude only shows logs and has nothing for tracing or traffic. True?**

Your coworker is mistaken. Besides its log tools, the Nimbus Land plugin lists eight monitoring tools in the Claude marketplace. Errors have `get_error` and `list_errors`, and traces have `get_trace` and `list_traces`. Incidents are covered by `list_incidents`. The remaining three are `get_analytics`, `get_traffic` and `get_browser_vitals`. Both of the areas your coworker ruled out are represented, then, with two trace tools and `get_traffic` on the list for apps hosted on Nimbus Land.